**New `auth` route on an MCP tunnel in Claude Enterprise: do I need a new certificate for the proxy?**

That depends on the kind of server certificate the proxy uses. A route to your authorization server creates a new tunnel hostname from the route name and the tunnel domain, for example `https://auth.abc123.tunnel.anthropic.com` for a route named `auth`.

A wildcard certificate already covers that hostname. The one from the setup component is a wildcard, so if you use it, nothing needs renewing. With any other kind of certificate, renew it with one that covers the new hostname as well. Do this check before you apply the change to the running tunnel stack.